**Q: Building a whole app takes more than one sitting. Is there a Claude example where a coding agent keeps going across sessions, and how does it keep its place?**

The Autonomous Coding Agent quickstart, in the GitHub repository anthropics/claude-quickstarts, demonstrates this. It is powered by the Claude Agent SDK and uses a two-agent pattern: an initializer plus a coding agent. The pattern can build complete applications over multiple sessions. Progress is persisted via git and a feature list, and the agent works through that feature list incrementally. Like the other Claude Quickstarts projects, it is a foundation to build upon and customize, and it requires a Claude API key.